A survey software vendor has long had Anthropic retain none of its data. It is now adding an edition for hospitals, and the plan calls for Anthropic's healthcare configuration. The developer assumed one more workspace in the current organization would do.

A workspace can't solve this, because HIPAA readiness applies to an entire organization. On Claude Models on Google Cloud (Anthropic managed), it can be enabled in the Claude Console only when the organization has no zero data retention (ZDR) arrangement. The vendor's path is as follows:

1. Set up a separate organization in another Google Cloud project.
2. Get active negotiated pricing with Anthropic for that organization as well.
3. Open the Claude Console with `roles/claude.admin` and enable HIPAA readiness there.

The **HIPAA compliance** card may take a day or more to appear after pricing starts. Once enabled, the configuration is permanent.